**Getting the exact last activity of a local session**

To learn precisely when a Claude Compliance API local session made its latest retained inference call, retrieve the session with `GET /v1/compliance/apps/sessions/local/{local_session_id}` or fetch its messages. A listed session may briefly show an earlier time if it is still active at a page boundary or at a `created_at` window's upper end. Sessions marked `truncated`, those with more than 100,000 calls, give only a lower bound even when retrieved. The field subject to these rules is `updated_at`.